# Reading Claude Tag's responses in shared Slack channels

What Claude Tag posts, or doesn't post, in a shared channel helps identify the situation. Two channel types appear below: Slack Connect channels, shared with another company, and channels shared across workspaces inside one Enterprise Grid.

**"This channel is now shared with another organization through Slack Connect, so this thread's earlier session can't continue here,"** You mentioned Claude in a thread it was working in before the channel was shared. Claude doesn't continue such threads. Start a new thread, and it works.

**No reply and no notice in a Slack Connect channel where Claude is turned on.** Several causes are silent. One is specific to Enterprise Grid: Claude is installed for the whole organization rather than per workspace, and none of your own workspaces hosts the channel.

**A reply with a notice about limits.** The channel is shared across Grid workspaces that all belong to your one Claude organization, and **Respond in all channels** is on. Claude is answering with only the access and settings on the organization's **Slack** page, without bundles, instructions, or memory set on a workspace or on the channel. The notice doesn't accompany every reply, so its absence doesn't mean the limits are lifted.

**A refused reply in a Grid-shared channel.** One possible cause is the guest check. Where guest access (**How should Claude work in channels with guests**) is at its default **Restrict**, that check runs first and can refuse the reply. This applies when all workspaces belong to one Claude organization, and also when the channel is shared with a workspace not paired to any Claude organization. In the unpaired case, an example trigger is that the app hasn't been added to the unpaired workspace.